Before quoting a project, a developer who builds HR dashboards for client companies wants to know which clients could get a panel showing the Claude courses their staff have taken. She assumes that any company using Claude qualifies, and she is about to promise the panel to everyone.

The data would come from the Admin API's enrollments endpoint for Claude Academy, Anthropic's site of courses on using Claude, where an enrollment is one member's record in one course. That endpoint has two conditions. The organization must be a Claude Enterprise organization, since the endpoint is available to no other kind. The organization must also not have HIPAA readiness enabled, because Enterprise organizations with that setting can't use the endpoint.

Her intake form now asks each client both questions. She offers the panel only to Claude Enterprise clients that have HIPAA readiness off.